**Q: We moved our Python tools onto an MCP server so they could return `structuredContent`. We still return a friendly text block too. Which one does Claude actually see?**

Claude sees the JSON, provided the call succeeds and the `structuredContent` object isn't empty. In the Python Claude Agent SDK, that JSON is delivered in place of any text blocks in the result's `content` array, so your friendly text doesn't reach Claude on those calls.

The rule is the same for both server types that can return `structuredContent` to a Python application: a standalone MCP server that you run separately and connect to, and an in-process `mcp.server.Server` object passed in an `McpSdkServerConfig`. The in-process option needs Python Agent SDK 0.2.140 or later.